**Can I change Claude Code's system prompt? What's even in it?**

Yes, with two flags. The system prompt is the block of instructions that Claude reads before your conversation on every request. It covers tool use, safe behavior, and response formatting, and it also forms the first layer of the prompt cache.

Choose the flag by how much you want to change:

- `--append-system-prompt` keeps the existing prompt and adds your text to it.
- `--system-prompt` replaces the prompt with yours.

If you only need an extra instruction, appending leaves Claude Code's own instructions in place.